**Progressive disclosure in large Agent Skills**

Progressive disclosure is the Agent Skills design in which an agent loads context on demand rather than up front. A large skill uses it by keeping core instructions in `SKILL.md`, moving detail into separate reference files, and telling the agent when to load each one. An instruction with a stated condition is more useful than a generic pointer such as "see references/ for details":

```markdown
Read `references/api-errors.md` if the API returns a non-200 status code
```